A research director at a small drug-discovery group is tired of answers she cannot check. She wants an AI system whose claims her team can trace, and one that stays useful from the early idea stage until the final paperwork is filed. Anthropic's offering aimed at teams like hers is Claude for Life Science Teams, presented at claude.com/solutions/life-sciences under the tagline "Chase the science that was out of reach." Anthropic describes it this way: "Claude works through problems alongside your team with full citations and audit trails, from your first hypothesis to the final submission." Both of her concerns appear in that claim. Citations and audit trails address traceability, and the span from hypothesis to submission covers the length of a project. The description is Anthropic's own statement about its product.